**How to sequence a Zoom Virtual Agent integration**

The Zoom plugin for Claude, a partner-built plugin in Anthropic's anthropics/knowledge-work-plugins repository, includes the reference skill `build-zoom-virtual-agent`. That skill lays out a common lifecycle of six steps for putting Zoom Virtual Agent chat on a website or inside a mobile app's WebView.

1. **Configure.** Set up a campaign or an entry ID in Virtual Agent admin.
2. **Initialize.** Start the SDK in its container, which is either a web container or a WebView container.
3. **Wait for readiness.** Hold every API call until the SDK is ready. The skill names two ways to wait: the `zoomCampaignSdk:ready` event or `waitForReady()`.
4. **Register bridge handlers if required.** This step is conditional. When native orchestration is needed, register `exitHandler`, `commonHandler` and `support_handoff`.
5. **Handle the conversation.** Follow the conversation lifecycle through `engagement_started` and `engagement_ended`, and manage UI state alongside them.
6. **Close.** End the chat with `endChat`, then clean up listeners.

Two steps carry conditions. Step 3 sets an ordering rule: initializing the SDK comes first, readiness comes next, and APIs are called only after that. Step 4 applies only when native orchestration is needed, and the other five steps are listed without such a condition. The final step has two parts, because the skill pairs `endChat` with listener cleanup.